On 2026-07-16, Anthropic's command-line tool extended its API coverage to tunnels for the Model Context Protocol (MCP). The feature is named MCP Tunnels, and it was the one named addition in that day's release from the anthropics/anthropic-cli repository, alongside unspecified manual API updates. The release was `ant` CLI 1.18.0.